A changes or commit scan in the Claude Security plugin for Claude Code produces a report saying that the change was reviewed rather than the repository. It states that a flaw the change takes no part in is out of scope and left to a scan of the codebase. Entries of `coverage.preExisting` are listed as candidates the verification panel judged real but predating the change. The report also gives `coverage.researchEffort`, the effort researchers were asked for, which is not measured, since the model's runtime may apply its own.